More frequent mixing of server and client tool calls in a single response is one difference between Claude Opus 5.6 and Claude Opus 5.5, and it can expose a flaw in an existing tool loop. If the loop adds other content, such as a reminder in text, when answering one of these mixed responses, the Messages API rejects the request with a 400 error. The safe reply holds `tool_result` blocks and nothing more.